One change per round is the normal practice in eval hill-climbing on a Claude-powered app, and a breadth pass breaks it on purpose by applying minimal coverage for many uncovered dimensions at once. Three reasons justify the break. The dimensions are independent of each other. The question being asked is coverage, not attribution of an effect to a particular change. And no single dimension would move the eval score far enough to be measured on its own.